A customer-managed encryption key (CMEK) is not restricted to one Anthropic organization on Claude Platform and Claude Enterprise. Several organizations can share it. A CMEK key is tied to an organization by carrying that organization's Anthropic ID, so a shared key carries the ID of every organization that uses it. Depending on the key management service, the IDs go in a key policy condition, a label, or a tag.